**Upstream MCP server (Claude Platform MCP tunnels)**

In a Helm deployment of MCP tunnels, an upstream MCP server is one that the Kubernetes cluster can reach at an address configured under `gateway.config.routes`. Once the Anthropic Helm chart has installed the tunnel stack, the server is put to work by attaching it to a Managed Agent or to the Messages API. Either one addresses it as `https://<route>.<your-tunnel-domain>/<path>`, where `<route>` is a key from those routes and `<path>` is whatever the server serves at. MCP tunnels on Claude Platform are in research preview and require an access request.